An analyst at a bike rental company knows what he wants to learn from the company's database but does not write query syntax fluently. He would prefer to describe the question in ordinary sentences. The MongoDB Atlas plugin for Claude works this way. According to its marketplace listing, it connects to any MongoDB cluster or Atlas project, and the user then works "all through natural language." Once connected, he can run queries and aggregations, inspect schemas and indexes, and read or write documents. He might first ask Claude to show him the schema of the rentals data, then ask in plain words for an aggregation over it. The same connection lets him write documents as well as read them.